`fallback-credit-2026-07-01` is a beta header for fallback credit, which lowers the cost of retrying a refused Claude request on another model. The feature is offered on select models through the Messages API, and Managed Agents doesn't support it. You need it only when the retry is your own code: send the header on both calls and place the refusal's `fallback_credit_token` on the retry. In Python:

```python
response = client.beta.messages.create(
    model="claude-opus-4-8",
    max_tokens=1024,
    cache_control={"type": "ephemeral"},
    messages=messages,
    fallback_credit_token=token,
    betas=["fallback-credit-2026-07-01"],
)
```